**Q: I'm trying to find good leads, so why would I care about a description of my worst customers? Seems like an afterthought.**

The lead-finder skill in Anthropic's Small Business plugin does not treat it as one. Its Ideal Customer Profile has a "Best customers look like" part and a "Worst customers look like" part, and the second holds the counter-pattern, meaning what the worst customers have in common. The skill's guide holds that the counter-pattern matters as much as the pattern describing the best customers. Its example is a finding such as "Anyone under 10 employees churns inside a year," which the guide says saves more money than any targeting criterion. The counter-pattern is written into the profile when it is clear.